# Design note: a request builder for group membership lookups

**Purpose.** An internal tool needs a small wrapper around List Compliance Group Members, the Claude API operation at `GET /v1/compliance/groups/{group_id}/members` that returns the members of one group. This note records how the wrapper builds its requests.

**Scope of a call.** Because the group is part of the path, the wrapper accepts a single group per call. A job covering several groups makes a separate sequence of requests for each.

**Authentication.** The wrapper copies Anthropic's documented curl request, which places the key in an `Authorization` header as a bearer token:

```bash
curl https://api.anthropic.com/v1/compliance/groups/$GROUP_ID/members \
    -H 'anthropic-version: 2026-10-21' \
    -H "Authorization: Bearer $ANTHROPIC_COMPLIANCE_API_KEY"
```

The key is read from the environment variable `ANTHROPIC_COMPLIANCE_API_KEY`, the same name that the example uses.

**Headers.** The endpoint's header list has two entries, both strings: `anthropic-version` and `x-api-key`. The wrapper always sends `anthropic-version`, with the value `2026-10-21` from the example. It omits `x-api-key`, which is optional and does not appear in the example request.

**Query parameters.** Both are optional, so the first request can go out with neither. `limit` is the maximum number of results; the wrapper validates it against the range 1 to 1000 and leaves it unset when the caller is content with the default of 500. `page` is sent only on follow-up requests and carries the pagination token from the previous response's `next_page` field.

**Token handling.** The wrapper types the token as a plain string and offers no helper for decoding it. The value is opaque and its format may change without notice, so no logic depends on its contents.